**Which attributes can I read back from `anthropic_beta_claude_tag_bundle_target` but not set?**

There are two, and both are Strings. `created_at` gives the time the Bundle was attached. `id` is the identifier of the Bundle Target, the attachment of one Bundle to one Slack channel or one Slack workspace that this Anthropic Terraform provider resource represents.

The `id` starts with `btgt_` and is opaque. It is a different identifier from the ones you supply as arguments: `bundle_id` starts with `capp_`, `slack_channel_id` starts with `slch_`, and `slack_workspace_id` starts with `slws_`. Both `created_at` and `id` are read-only.